Data retention in the unified Claude experience (Chat and Cowork unified on Team plans) follows what members delete. Conversations are kept until the member deletes them. Conversations in a project are deleted with the project once the user deletes it, and project memory is deleted when the project is. Deletion finishes in the background. Anthropic may retain content flagged by its trust and safety systems or as required by law.